`The retry over SSH failed too` can appear when a Claude Code plugin clone fails. It calls for the usual repository and credential checks plus two more. Verify that the machine can reach `github.com`. Also verify that the repository and `ref` named in the plugin's entry in its marketplace, the catalog it installs from, both exist. If either is missing, ask the marketplace's owner to fix the entry, and refresh the catalog before retrying. After the checks, run `claude plugin install` in your shell again.